With a two-person operations crew, a ferry-timetable assistant has no appetite for running another bucket. The developer would still like to use the company's own encryption key and have colleagues, not Anthropic staff, look at flagged activity.

Enterprise Data Controls fits, provided the workspace is eligible for Enterprise Frontier Safeguards (EFS, in beta). It is a set of features for EFS-eligible workspaces that use Anthropic-managed storage instead of EFS. The workspace can use a customer-managed key (CMEK), which is permanent once attached and turns off some features. On Claude Platform (the Claude API, set up in the Claude Console), it can also turn off Anthropic Human Review.

Anthropic still stores the Sealed Safety Data, meaning encrypted prompts, responses, and model reasoning. For that reason, Enterprise Data Controls is neither EFS nor Zero Data Retention (ZDR).